# How to vouch for a fork's commit in Claude Approvals

Use these steps when a pull request from a fork is held up in the **Claude Approvals** check because its classifiers don't count yet. Classifiers are what policy rules can consult about a change, such as Code Review or a custom classifier. On a fork's pull request, Claude Approvals disregards all of their answers, Code Review's included, until a maintainer has vouched for a commit.

**Before you start:** you need write access to the repository, since that is what makes you a maintainer for Approvals. The procedure applies outside observe mode, the mode whose check titles start **(observe mode)**.

1. Read the change.
2. Copy the full SHA of the pull request's latest commit.
3. Post a new comment that holds the command and the SHA, with no other text. With an example SHA, it looks like this:

```text
@claude approvals rerun 3f9c2a7e41b85d06c9e1f47a2b6d8035ce914b72
```

Classifiers can then run for that commit, and their runs are billed. A 😕 reaction on your comment means that the command wasn't carried out in full.

**Leaving out the SHA:** a bare `@claude approvals rerun` can cover whichever commit was latest at the moment you commented. Including the SHA names the commit explicitly.

**Bots:** Approvals can act on `@claude approvals rerun` from a GitHub App's bot account, but that comment doesn't vouch for a fork's commit.

**What remains afterward:** your vouch isn't counted as approving. Outside observe mode, if a rule covers a changed file, a maintainer other than the pull request's opener still has to approve before the check can pass.